**Overlaying answers on a PDF form**

To place text next to each field of a PDF form, an application needs field positions that it can trace to the page. Uploading the PDF to the Claude API does not give that, because the server turns pages into pixels at dimensions the developer has no say over, and mapping Claude's coordinates back is unreliable. Converting the pages beforehand removes the unknown: the application picks the pixel size and knows how it relates to the page. The fix is to rasterize the pages to images yourself.